Each failing example in an auto-parts lookup assistant's test file gets the same home-made cure: the developer writes a prompt rule for that exact example, reruns the file, and watches the Claude API app's score rise toward perfect.

Eval hill-climbing, the run-read-change-rerun workflow reached through the `/claude-api hillclimb` command, treats this as self-deception to avoid. When the cases used for tuning are also the cases used for scoring, the score shows how closely the app was fitted to those examples, and the developer ends up fooled by the number.

The workflow keeps two roles apart. Some cases are read during iteration to understand failures and choose changes. The result comes from the test set, as its score change versus the starting point. For the parts assistant, the examples that inspired the prompt rules cannot also serve as proof that the rules worked.